**Test plan: covering preserved thinking across a multi-cloud Claude deployment**

**Behavior under test.** Preserved thinking determines whether a Claude model can use a thinking block, its reasoning from an earlier turn, that the application sends back. Each suite runs a multi-turn conversation on the platform, API, and model combinations where the feature is listed.

**Suite 1: Messages API, full coverage.** Run all nine models (Claude Fable 5.2 and 5.1, Claude Mythos 5.2 and 5.1, Claude Opus 5.6 and 5.5, Claude Sonnet 5.6 and 5.5, Claude Haiku 5.5) on each of five targets:

- Claude API
- Claude Models on Google Cloud (Anthropic managed)
- Claude Models on Google Cloud (Google managed)
- Amazon Bedrock (bedrock-runtime)
- Microsoft Foundry (hosted on Anthropic)

**Suite 2: AWS.** Treat AWS as three separate targets. Amazon Bedrock needs four model cases and Amazon Bedrock (bedrock-runtime) needs the nine from Suite 1, both on the Messages API alone. Claude Platform on AWS needs seven model cases, each run on the Messages API and again on Managed Agents.

**Suite 3: Managed Agents.** Reuse each platform's Messages API model list, because the two lists match wherever Managed Agents is listed. That means nine cases on the Claude API, nine on Claude Models on Google Cloud (Anthropic managed), and seven on Claude Platform on AWS.

**Exclusion.** Don't schedule Managed Agents cases for Claude Mythos 5.2 or Claude Mythos 5.1 on Claude Platform on AWS. For those two models, the Claude API and Claude Models on Google Cloud (Anthropic managed) are the only places that list preserved thinking in Managed Agents.